When a local development copy of a Claude Code plugin and an installed marketplace plugin share a name, the local copy takes precedence, unless managed settings force-enable that plugin. This precedence rule dates from Claude Code version 2.1.74, which applied it as a change to the `--plugin-dir` flag.